With the Claude Tag API, an organization tailors whether Claude is on in Slack and how it behaves, such as its instructions and model, without editing each channel in claude.ai. It fits turning Claude on or off in one channel, giving a workspace's channels the same behavior, approving channels before Claude answers, and keeping Slack configuration in a repository. Existing Terraform users should manage Claude Tag with Terraform instead. A setting that a channel should inherit is best left alone. The API is a beta for Claude Enterprise organizations only.